**Does Zoom have just one way of verifying webhooks, or several? I keep seeing two different things mentioned.**

There are two. The webhook verification reference in the partner-built Zoom plugin, part of the anthropics/knowledge-work-plugins GitHub repository, lists them separately:

1. **URL validation** verifies your endpoint during setup, when you configure the webhook URL.
2. **Request signature verification** verifies each webhook request, so you can confirm that it came from Zoom.

They differ in timing and in what gets checked. URL validation is a setup step in which Zoom checks your endpoint. Signature verification recurs on every incoming request, and there your code checks Zoom's message. Both use an HMAC-SHA256 hash keyed with your webhook secret token.